`thinking: {"type": "adaptive"}` is the only thinking setting under which `block_binding` works on Claude Sonnet 5.5 and Claude Haiku 5.5. `block_binding` is the beta Claude API object that controls how a request handles thinking that fails the prefix check against its conversation. With another setting on these two models, either remove `thinking` and `redacted_thinking` blocks from the turns kept after compaction, or satisfy every condition: each compaction runs on a model with preserved thinking, kept turns directly follow the summarized messages unchanged, and `system` and `tools` stay the same.